One struct can describe what a tool accepts and also hold the arguments that come back in a tool call. That is how tool use works in the beta Anthropic Rust SDK for the Claude API. The developer writes a type and documents its fields, for instance `/// The city to look up` above `city: String`, and never writes the JSON schema. Deriving `serde::Deserialize` and `schemars::JsonSchema` lets `schemars` generate the schema from the type and comments, and `parse_input()` delivers the call's input in that type:

```rust
let GetWeather { city } = call.parse_input()?;
```